A per-invocation allow list in the Anthropic Sandbox Runtime should go away once its command is finished, and a spawned child can finish in two ways: it exits, or it never starts and emits `error`. The README's example handles both events. To clear all lists together, call `reset()`; to swap a list, call `registerCommandNetworkLists` with the same id, which overwrites the earlier one. Removing a single list, harmlessly even if none exists for that id, is the job of `SandboxManager.unregisterCommandNetworkLists`.

```typescript
const unregister = () => SandboxManager.unregisterCommandNetworkLists(commandId)
child.once('exit', unregister)
child.once('error', unregister)
```